**Q: How would I retrieve a memory version when using Claude through Google Cloud, the Anthropic managed option? I can't work out where the project and workspace go.**

Both belong in the URL, ahead of the usual memory store path. For Google Cloud (Anthropic managed), the beta Retrieve a Memory Version request goes to `claude.googleapis.com`:

```bash
curl https://claude.googleapis.com/v1/projects/$ANTHROPIC_GOOGLE_CLOUD_PROJECT/locations/global/workspaces/$ANTHROPIC_GOOGLE_CLOUD_WORKSPACE_ID/invoke/v1/memory_stores/$MEMORY_STORE_ID/memory_versions/$MEMORY_VERSION_ID \
    -H 'anthropic-version: 2026-10-21' \
    -H 'anthropic-beta: agent-memory-2026-07-22' \
    -H "Authorization: Bearer $(gcloud auth application-default print-access-token)"
```

The location segment is `global`, and `/invoke` separates the workspace part from `/v1/memory_stores/...`. The bearer token comes from `gcloud auth application-default print-access-token` instead of an Anthropic API key. Use the store's `memstore_...` ID and the version's `memver_...` ID for the last two variables.